**We hold both Defense Access and Red Team Access. Is it fine to put both on one shared workspace to keep admin simple?**

Keep them apart. When an organization is approved for more than one Cyber Verification Program (CVP) tier, each grant should be handled like any other privileged access and kept in its own workspace, role, or cloud account.

In practice, Claude Console assigns the program by workspace, so Defense Access and Red Team Access would each get a separate workspace. Claude Enterprise assigns it by role, so each tier would get its own custom role. If you reach Claude through a linked cloud provider, use a separate cloud account for each grant.